**Q: I have Cyber Verification Program access. Where does Claude Code show my tier, and why might it be missing?**

Claude Code 2.1.332 added your Cyber Verification Program access tier to the startup header, where it appears beside the model name. Two conditions apply. The tier must apply to the model named in the header, and you must be signed in with a claude.ai account. When the tier is missing on 2.1.332, check those two things: whether your tier covers the model that the session is using, and whether the sign-in is a claude.ai account.